Knowing Slack's own IDs for a workspace and a channel, such as `T01ABCD2EFG` and `C05HJKL6MNP`, is enough to look up the ID that Claude Tag uses for that channel. Pass them as `slack_workspace_id` and `slack_channel_id`, then read `id` from each item in `page.data`. The value starts with `slch_` and should be stored. In the Python SDK for the Claude Tag API (beta, Claude Enterprise only, Enterprise Admin API key required), the method is `slack_channels.list`:

```python
client = anthropic.Anthropic()

page = client.beta.organization.claude_tag.slack_channels.list(
    slack_workspace_id="T01ABCD2EFG",
    slack_channel_id="C05HJKL6MNP",
)

for channel in page.data:
    print(channel.id)
```